Logging a clinic deadline means recording which case it belongs to (ID and name), the practice area, one line on what is due, the date plus time and timezone where they apply, the responsible owner student, and where it came from, such as a court order, statute 8 USC § 1229a or a contract's cure period. It also gets a type: filing, hearing, statute-of-limitations, discovery, cure-period, response, notice or other. Anthropic's legal-clinic plugin (claude-for-legal repository) collects these through the `--add` mode of `/deadlines`, which builds the entry's `id` itself as `[case]-[short-desc]-[YYYY-MM]`.